An administrator with existing Bash hooks, whether in a plugin or in Claude Code managed settings, can run them on Windows devices with Claude Desktop on 3P without rewriting them. The hook must not carry `"shell": "powershell"`, and it needs `"onFailure": "block"` if a failure or timeout should stop the tool call, since otherwise the call proceeds. What each device needs is Git for Windows installed at the default path `C:\Program Files\Git`, followed by quitting and reopening Claude Desktop.